### Singular or plural parameter names?

*I keep second-guessing myself between `speed` and `speeds` in Claude usage report URLs. Can someone list the exact filter names?*

On `/v1/organizations/usage_report/messages` (legacy Usage and Cost API, Claude Console organizations), every filter name ends in square brackets: `api_key_ids[]`, `workspace_ids[]`, `models[]`, `service_tiers[]`, `context_window[]`, `inference_geos[]`, and `speeds[]`. Notice that `context_window[]` is the one written in the singular.

Your confusion comes from grouping. The data residency and speed filters are plural, but the values you hand to `group_by[]` are singular:

```text
inference_geos[]=us          (filter)
group_by[]=inference_geo     (group)

speeds[]=fast                (filter)
group_by[]=speed             (group)
```

So `speeds` names the filter parameter, and `speed` names the dimension you group by.